**Q: Is there anything in Anthropic's Claude Academy about UX design when you're building apps with AI? I can get working code, but the interfaces feel off.**

Yes. The Claude Academy course "AI Fluency for Builders" has a lesson on this: Lesson 7, "Discernment for user experience". It takes about 15 minutes and covers three topics. The first is the set of user experience (UX) principles that matter most when you work with AI. The second is why a prompt like "make it look good" produces nothing useful. The third is how to close the gap between a critique you would give a colleague and a description that AI can execute.